**Idle notifications in Claude Code agent teams**

An idle notification is what a teammate in a Claude Code agent team automatically sends the lead when it finishes and stops. The notification includes the teammate's final answer. If a teammate's turn ends on an API error, it notifies the lead that it failed and includes the error text. The lead is the session that coordinates the team, and agent teams are experimental, enabled by setting `CLAUDE_CODE_EXPERIMENTAL_AGENT_TEAMS=1`.